**Q: I expected to send a message to a Managed Agents session and get the reply back as a return value. How do I really get the agent's answer in Python?**

Claude Managed Agents sessions (public beta as of April 2026) are event-driven. You open the event stream, send a `user.message` event inside it, and read events until the session goes idle. The reply text is in the text blocks of `agent.message` events:

```python
with client.beta.sessions.events.stream(session_id) as stream:
    client.beta.sessions.events.send(
        session_id,
        events=[
            {
                "type": "user.message",
                "content": [{"type": "text", "text": user_text}],
            }
        ],
    )
    for event in stream:
        if event.type == "agent.message":
            for block in event.content:
                if block.type == "text":
                    print(block.text)
        elif event.type == "session.status_idle":
            break
        elif event.type == "session.status_terminated":
            break
```

To get one string, collect each `block.text` in a list and join the parts.